**Q: I don't use a terminal at all, just Claude.ai on a paid plan. Am I right that Anthropic's example skills are already there for me?**

Yes. The README of Anthropic's anthropics/skills GitHub repository states that its example skills are all already available to paid plans in Claude.ai. The paid plan is the condition attached to that statement. Skills are folders of instructions, scripts and resources that Claude loads for specialized tasks, and you can also upload custom ones of your own in Claude.ai. To use any skill from the repository or to upload a custom skill, the README directs you to the instructions in the "Using skills in Claude" support article on support.claude.com.